**When did Cowork and Claude Code transcript retrieval stop being beta?**

Fetching the transcript of a Cowork session or a Claude Code session ceased to be a beta capability on August 26, 2026. Earlier that month, on August 11, transcripts of such sessions running on users' machines had arrived in beta for Claude Enterprise organizations. The feature that serves these transcripts is the set of session endpoints in the Compliance API, and its exit from beta named only those two kinds of session.